Lucía works support for a software vendor, and customers paste raw JSON into tickets. One snippet has two similar-looking identifiers and several empty values, and she cannot tell what she is reading.

It resembles the example response of Get Session Thread, a beta Claude API endpoint for Managed Agents that returns one execution thread of a session. The telling fields in that example are:

```json
{
  "id": "sthr_011CZkZVWa6oJjw1rgXZpnBt",
  "archived_at": null,
  "parent_thread_id": null,
  "session_id": "sesn_011CZkZAtmR3yMPDzynEDxu7",
  "status": "idle",
  "type": "session_thread",
  "workflow_run_id": null
}
```

The `type` value `session_thread` marks the object as a thread. Its own `id` begins with `sthr_`, while the `session_id` begins with `sesn_`. The sample thread's `status` is `idle`, and `archived_at`, `parent_thread_id` and `workflow_run_id` are all `null`. Lucía now knows which identifier is which, and that nulls in those three fields also appear in the example.